**`allowWrite`, `denyWrite`, and write `ask` entries on Linux and WSL2**

Claude Code's `sandbox.filesystem.allowWrite` and `denyWrite` lists, along with `ask` entries for writes, accept just one wildcard on Linux and WSL2: a trailing `/**`, which makes `~/build/**` cover the same directory as `~/build`. An entry like `./src/*` covers only a file or directory in `src` whose name is `*` itself, and covers nothing when no such path exists. Write the directory instead, or list each path separately:

```json
{
  "sandbox": {
    "filesystem": {
      "denyWrite": ["./src"]
    }
  }
}
```